A weather dashboard asks Claude, through the Claude API, to compare conditions in four cities. The lookups are independent, yet Claude fetches them one after another and the page feels slow. The developer's loop happens to send each lookup's answer back as its own message.

Parallel tool use means Claude making several tool calls together. When Claude works sequentially where parallel calls would be better, the likely cause is how the message history is formatted. Claude requests a call with a `tool_use` block, and the application replies with a `tool_result` block holding the output. Multiple `tool_result` blocks belong in ONE user message, not one per turn. For the dashboard, the loop should run all the lookups Claude requested, collect their outputs, and send every `tool_result` block back in a single user message.